Daniel, a backend developer, keeps API keys in an environment file and wants a reminder whenever one is added there, without alerts on every other edit.

The writing-hookify-rules skill in the hookify plugin of Anthropic's claude-plugins-official repository shows this case as a multi-condition file rule:

```markdown
---
name: warn-env-file-edits
enabled: true
event: file
conditions:
  - field: file_path
    operator: regex_match
    pattern: \.env$
  - field: new_text
    operator: contains
    pattern: API_KEY
---

You're adding an API key to a .env file. Ensure this file is in .gitignore!
```

Both conditions must hold, so the rule fires only when the path ends in `.env` and the new text contains `API_KEY`. A second example in the skill works the same way: `file_path` matching `\.tsx?$` together with `new_text` matching `console\.log\(` catches console.log in TypeScript files.